Managed Agents vision on Amazon Bedrock has the status Available for all Claude models, with one restriction attached: base64 sources only. Vision is the feature through which Claude receives images. The Claude API defines three source types for an image, namely base64 data embedded in the request, a URL to a hosted image, and a Files API `file_id`. A Claude Managed Agents session on Amazon Bedrock accepts the first of these and neither of the other two.